**Q: If I change my mind in the middle of `/install-github-app`, can I bail out? And does it undo everything?**

You can stop by pressing Esc in Claude Code, but treat it as a stop and not an undo. If Claude Code is already writing a change to the repository, it finishes that change. It then starts no new ones.

Read the closing message after you stop. It lists what has already happened in the repository during setup of the Claude Code GitHub Action, for example a branch that was pushed or a secret that was saved. That list tells you what state the repository is in.